Garrett French, owner of Driller Design Co. in Tulsa, Oklahoma, described his company's use of Claude during the first leg of Anthropic's Claude SMB Tour. He said that at 6:00 am every morning Claude looks through the company's CRM, gets all of the to-do list items and prioritizes them. It then sends an email stating what needs to be done that day and the biggest priorities. "We call it the daily briefing," he said.